An engineer at a logistics firm works with Claude Code by hand and also controls it from an Agent SDK program. When a turn is cut short, he wants to tell a keypress in the terminal from a request made by his program.

The `Interrupt` hook event (Claude Code v2.1.335 or later) runs when an interrupt ends Claude's turn in the main conversation, and its `via` field gives the channel. The value is `terminal` when the interrupt comes from the session's own terminal, and `client` when it is a request from an app or service, such as an Agent SDK program. Pressing `Esc` while Claude is responding yields input that includes:

```json
{
  "source": "user",
  "reason": "stop",
  "via": "terminal"
}
```

Because `via` is optional, his logging script needs a fallback for input that lacks it.